Every employee at a bike-share company suddenly finds Claude refusing their requests. The developer checks the in-house server that approves prompts: it returned errors for a while, and then its incoming traffic went silent.

That pattern matches the circuit breaker in Inference hooks, the Claude Enterprise feature that holds prompts and tool calls until an AI security server returns an allow or deny verdict. Sustained webhook failures attributable to the server trip the breaker, which stops enforcement. Anthropic no longer contacts the server, and the organization's **Failure handling** choice applies to every inspected request. This company selected **Block the request**, so its users stay blocked until the breaker resets.

To confirm, the developer opens the endpoint health area of the Inference hooks settings page, where **Endpoint status** reads Tripped. Fixing the server and turning **Enforce verdicts** back on resets the breaker.